A job queue that leaves a paused Claude turn waiting for 30 hours will find that its token has already expired. The limit is 24 hours, measured from the response that delivered the token. A delay of 6 minutes is enough to miss the window when the token is of the `available_on_other_model` kind, which lasts only 5 minutes. Both figures are the lifetimes of resumption tokens in Resumable Messages, the beta feature enabled with `resumption-2026-10-08`.